In the `/pre-meeting` skill of Anthropic's Claude for Financial Advisors plugin, the plan snapshot is the data pulled from the planning platform, for example MoneyGuide. This snapshot has no review window, because it reads the household's plan as it stands right now. When Claude dispatches the pull to a subagent, the dispatch states that fact where a window would normally go. It never leaves the spot blank, and it never passes the review timeframe, which would imply a lookback that the planning platform doesn't have.